Reasoning from a finished tool call stops being needed in context when the next `user` turn begins, and its fate on the Claude API depends on the model. With a stripping model like Claude Haiku 4.5, the developer can pass the block back and the API discards it. With a keeping model like Claude Haiku 5.5 or Claude Opus 4.5, the block stays by default, and removing it calls for thinking block clearing.